**Which Claude API call keeps my hold on a work item in a self-hosted sandbox environment alive?**

That is the Record Heartbeat endpoint, part of the beta environment work API. It records a heartbeat for one work item so that the lease on that item is maintained:

```
POST /v1/environments/{environment_id}/work/{work_id}/heartbeat
```

Two path parameters identify the target, and both are strings: `environment_id` names the environment and `work_id` names the work item within it. Requests send the header `anthropic-beta: managed-agents-2026-04-01`. Keep in mind that the pre-built environment worker shipped in the SDKs and CLI calls this endpoint for you, so you don't need to invoke it yourself.